**Identity and grant rights in a self-hosted Agent Proxy setup**

The self-hosted Agent Proxy for Claude Code, in public beta, depends on sessions being unable to take over the identities used by the proxy's VM or by the orchestrator. Identities that sessions can use must not run workloads as those identities, assume them, impersonate them, or create credentials for them. They must also be unable to grant anyone such rights, or to grant any role or permission in the projects, accounts, clusters, and secret managers involved.